Themba, an in-house brand coordinator, is about to give Claude his company's entire asset archive: thousands of icons and a few huge pictures. He wants to know what will fit before he adds it as a design system, the brand folder that Claude Desktop on third-party (3P) uses for designs and slide decks.

A design system added from a folder can hold up to 4,080 files and 256 MB. In versions before Claude Desktop 20.10192.0, the file limit is 1,024. Any file larger than 20 MB is skipped, so his oversized pictures won't be included unless he shrinks them.

Location can matter as well. If the administrator has set `allowedWorkspaceFolders`, the design system folder has to sit inside one of the allowed folders, so Themba may need to move it there before choosing it in **Settings > Design systems**.